An invoice written as plain text holds values that a program needs as separate fields: who the customer is, when it was issued, its number, the items billed and the total amount. Getting from that text to readable fields is an extraction job, and the Claude Platform feature for it is structured outputs. The developer supplies a JSON schema naming the fields, and a supported model like `claude-opus-5-6` responds with JSON that matches it.